**`daemon.log` and `daemon/roster.json` in Claude Code**

`~/.claude/daemon.log` is the log of the Claude Code supervisor, the background service that keeps background sessions working after agent view (research preview) or the terminal closes. `~/.claude/daemon/roster.json` is the list of running background sessions, and it is used to reconnect after a restart. Both paths assume the default config directory. When `CLAUDE_CONFIG_DIR` is set, the supervisor uses that directory in place of `~/.claude`.